Claude Enterprise analytics consists of the dashboard, Analytics chat, and the Analytics API. Together they report what an organization's members actually do with Claude. Admins read the reported numbers against the rollout objective, the statement of what success looks like and what constraints apply, in order to see whether adoption is spreading through the organization or stalling in a few groups.